**Where to begin bringing memories into Claude (legacy memory)**

With an export from another AI provider ready, a user on the web or Claude Desktop can click "Get started" on the home screen card titled "Import memory to Claude." The settings route is to select "Import" in the Memory section, found under Settings > Your Claude or, in the older layout, Settings > Capabilities. Either path opens Claude's experimental memory import flow on the legacy memory experience, Claude's older memory version. Enterprise organizations on that version currently have no import access.